**When the Sentry autofix host logs "fixes are already running", Sentry will just send that issue again later, right?**

No, Sentry does not redeliver. That message in the Sentry autofix quickstart means `AUTOFIX_MAX_ACTIVE` sessions were in flight and the new issue was skipped. Raise the limit, or start the issue yourself once there is room:

```bash
npm run fix -- <SHORT-ID>
```

Spending has its own limit. A session that hits `AUTOFIX_MAX_USD` ends `failed` with the note `stopped: budget_reached`. Raising the variable applies to new sessions, while raising the paused session's budget in the Console resumes that session.